A legacy modernization project can end up producing more technical debt instead of business value. To avoid that result, an organization has to know where it stands today, what resources it can draw on and which obstacles might block the work, all before the initiative begins. Engineering skill is only part of what is needed, alongside strategic planning and candor about what the organization can do. This is the opening argument of Chapter 07, "Getting started with code modernization," in Anthropic's guide The Code Modernization Playbook.